Tomás prototyped a recipe assistant against `https://api.anthropic.com/v1/messages`. His startup now runs Claude through Google Cloud's Anthropic-managed option, and he expects to relocate the model name and API version, as a friend on the Google-managed option did.

He can leave both where they are. For the beta Create a Message endpoint of the Messages API, Anthropic's Google Cloud (Anthropic managed) example specifies these two items the same way as the direct Claude API example. The version is a header, and the model is a field in the JSON body:

```bash
-H 'anthropic-version: 2026-10-21' \
-d '{"max_tokens": 1024, "model": "claude-opus-5-5",
     "messages": [{"role": "user", "content": "Hello, world"}]}'
```

His changes are the URL, which moves to `claude.googleapis.com` and includes his project and workspace ID, and the bearer token, which comes from `gcloud auth application-default print-access-token`. The friend's Google-managed route is the one that puts the model in the URL and `anthropic_version` in the body.